**Is checking the longest side enough to avoid a resize by Claude?**

*Our upload guard passes anything with `max(width, height) <= 1568`. Safe for a standard-resolution-tier model?*

No. Claude enforces a visual token limit separately from the edge limit, and the token limit can trigger a resize on its own. Overlooking it is the most common cause of misaligned coordinates. An A4 page scanned at 130 DPI measures 1075×1520 and passes your guard, yet it costs 39 × 55 = 2,145 visual tokens against the standard tier's budget of 1,568, so a standard-tier model resizes it to 924×1307. Add a token check in Python:

```python
import math

def count_image_tokens(width: int, height: int) -> int:
    return math.ceil(width / 28) * math.ceil(height / 28)

count_image_tokens(1075, 1520)  # 2145
```